**Q: What goes in a per-model price entry for Claude Desktop on 3P? Can I skip the cache fields?**

All five fields are required. The key `inferenceModelPricing` ("Model pricing", an object array, since version 1.37937.0) in Claude Desktop on 3P (third-party) replaces Anthropic list price in the Usage page estimate. Rates are USD per million tokens, and `cacheWritePerMtok` applies to 5-minute and 1-hour prompt-cache writes alike. The alias and numbers below are placeholders for your own:

```json
{"inferenceModelPricing": [
  {"name": "my-gateway-alias",
   "inputPerMtok": 1, "outputPerMtok": 1,
   "cacheReadPerMtok": 1, "cacheWritePerMtok": 1}
]}
```

For `name`, use a listed model ID or another ID or alias your provider serves. A built-in Claude ID also covers its dated and provider forms. The key is ignored while `inferenceModelPricingEnabled` is off.